An invoice-extraction pipeline written by Sanjay asks Claude for JSON matching a schema. He is adding a backup model for policy declines and isn't sure whether he has to copy the schema into the backup's settings.

He doesn't. In the beta Claude Messages API, with the `server-side-fallback-2026-07-01` beta header, a `fallbacks` entry's `output_config` is combined with the request's `output_config` one field at a time. An entry that leaves out `format`, the JSON schema setting for output, uses the request's `format`. Setting `format` to `null` runs that attempt without a format:

```json
{
  "fallbacks": [
    {"model": "SUBSTITUTE_MODEL", "output_config": {"format": null}}
  ]
}
```

Setting the entry's entire `output_config` to `null` goes further: the attempt runs without a format or a task budget, at the default effort of the fallback model. Since his parser needs the schema, Sanjay leaves `format` out.